**Q: Transcripts live in sessions, so my understanding is that the ZDR and HIPAA limits of Claude Managed Agents only concern the sessions endpoint. Environments and agents are just config, right?**

The limits reach further than sessions. The data-handling status of Claude Managed Agents (beta) applies to three endpoints:

- `/v1/agents`
- `/v1/sessions`
- `/v1/environments`

That status has two parts. Managed Agents is not eligible for HIPAA, across all its sub-features. It is also not eligible for zero data retention (ZDR), with self-hosted Managed Agents under Legacy ZDR as the single exception. You're right that sessions are stateful and that their transcripts persist until you delete them. Even so, the agents endpoint and the environments endpoint, which handles sandbox configurations, carry the same status as the sessions endpoint.